# What the empty bucket of a chat tag report contains

A report from the Usage and Cost Analytics API can split usage and cost by a chat and session tag when the request groups by `tags.claude_apps[<key>]`. Reporting by tag is in beta and uses the header `analytics-usage-cost-2026-08-24`. Such a report is expected to include rows where the value is `null`, and marking the tag as required doesn't make them disappear. The contents of those rows fall into three families.

**No value was there to record.** A chat or session that had no value for the tag is reported without one, and all incognito chats are in this family. So is usage from apps where members can't set tags.

**A project was involved.** When usage takes place in a project that had no value for the tag, it's reported as `null`. This holds even if the chat or session carried a value before it moved into that project. Usage that occurred in a project but has no project recorded ends up in the same rows.

**The chat was tagged, but part of its cost wasn't.** Some usage in a tagged chat or session arrives without the tag because the app didn't send it along. Part of the cost of each claude.ai Research run is also reported with no value, whether or not the chat has a tag.

The second and third families explain why the `null` amount can't be read as a measure of members who skipped tagging. A member might tag a chat correctly, start a Research run in it, and later move it into a project with no value for that tag. Both steps add spend to the empty bucket.